# True or false: marking and routing ZDR end customers on Claude

Test yourself on offering zero data retention (ZDR) to your end customers. A "mark" is the `efs_edc_20261119` entry that you set in a user profile's `policy_attestations`.

**"An eligible end customer can get ZDR without a mark."** False. Marking their user profile is required.

**"Two small customers can share one marked profile."** False. The mark speaks only for the end customer you checked, so don't reuse the profile.

**"A mark is a representation to Anthropic."** True. It tells Anthropic that you established eligibility as your terms require. If those terms require records, it also says you have them, and an audit is possible.

**"Move the traffic first and mark people afterward."** False. Once access is on, marking comes first, then the move to the workspace with ZDR.

**"We can announce ZDR as soon as a customer is marked."** False. Wait until access is on, eligibility is recorded, the mark is set, and the traffic has moved.

**"One workload may serve both eligible and ineligible customers."** True, provided it picks each request's workspace from your eligibility results. After a workspace change, some resources in the old workspace are out of reach, so find out which ones are workspace-scoped.

**"A `400` on the marking update always means a bad list ID."** False. An unpublished or retired `elst_` version ID is one cause. The others are a missing `platform-efs-attestation-2026-11-05` beta header, an organization without access to the eligibility list, and sending `{"type": "policy"}` when your organization has to name a list version.